**Q: I wrote a little webhook server for Claude Code channels. Do I need to keep it running in another terminal tab, and where do I tell Claude Code about it?**

You don't run it yourself. A channel is an MCP server that pushes outside events into a Claude Code session (channels are in research preview), and you register it in your MCP config like any other MCP server. A project-level `.mcp.json` for a Bun script looks like this:

```json
{
  "mcpServers": {
    "webhook": { "command": "bun", "args": ["./webhook.ts"] }
  }
}
```

At startup, Claude Code reads that config and spawns each server as a subprocess. Your HTTP listener then comes up automatically on the port your code configures. During the preview, a custom channel also needs `claude --dangerously-load-development-channels server:webhook` to register.